Responding to an incident may depend on telling what an agent did apart from what a developer did. Most external logs, however, record just the developer's name, because the agent works within that person's session. Anthropic's enterprise guide to securing coding agents explains the default behind this: unless set up otherwise, an agent takes on the overseeing developer's identity when it runs in Claude Code.